Build it is a view that every Claude 3D Builds design has. It shows the parts needed and can include files for making them. If assembly steps aren't there, they can be requested in the chat. Editing a design by hand may put the steps in Build it out of date; clicking "Update" has Claude update them. Claude 3D Builds is in beta on Pro, Max, and Ultra plans.